**We deploy Claude Desktop settings through MDM rather than the admin console. A colleague says non-Google client secrets always require a helper script. True for us?**

Not for your delivery method. The limit your colleague means applies to the Enterprise Admin Console, which stores a secret only for a Google Desktop app client and otherwise holds just the path of a script that prints the secret. A configuration delivered by MDM or by a bootstrap server can instead carry any identity provider's secret inline, in `oauth.clientSecret` of the server's `managedMcpServers` entry. Use one method or the other: in a configuration file that sets both the secret and the helper script, the script wins.